A team lead named Oskar keeps three internal cheat sheets of error fixes: one for colleagues in the terminal, one for those in the desktop window, and one for those running work in the cloud. Keeping them in sync is tedious.

For Claude Code runtime errors he needs only one. The CLI, the Desktop app and cloud sessions all wrap the same Claude Code CLI, so the same runtime errors and recovery commands apply to all three. The Claude Code error reference serves each of them.

Wrapper and IDE errors are the exception. The program that launches Claude Code prints those messages, not Claude Code itself, so they do not carry across in the same way. For other issues specific to one surface, Oskar can point people to the troubleshooting section on that surface's page.